An esports tournament recap generator runs on Microsoft Foundry, and its developer wants fresh match results without filling the context window with unrelated pages. Whether that is possible depends on how the deployment is hosted.

Claude's web search tool is stable on Microsoft Foundry. The platform listing for Foundry names only the basic version, `web_search_20250305`, without dynamic filtering. Dynamic filtering, where Claude writes and runs code to keep only relevant results, is available for Foundry deployments hosted on Anthropic.

So the first step is to find out whether the deployment is hosted on Anthropic. If it is, filtering needs `web_search_20260209` or later plus a Claude 4.6 or later model or Claude Mythos Preview. If it is not, `web_search_20250305` is the version to use. Filtering is also offered on the Claude API, Claude Platform on AWS and Claude Models on Google Cloud (Anthropic managed).